A competitive intelligence lead keeps her team's research in DrugBank projects, which are pages of data and note blocks. Before moving the work into Claude, she wants to see which tools exist for managing them.

The DrugBank plugin for Claude lists two relevant groups. For projects:

```
create_project
list_projects
get_project
set_project_status
update_project_overview
```

For blocks:

```
get_block
add_data_block
add_note_block
update_data_block
update_note_block
refresh_data_block
move_block
restyle_block
remove_block
mark_block_reviewed
```

The connector writes to a user's own DrugBank projects when the user asks it to, so she can request edits from inside Claude. Her organization's administrators can limit which actions are allowed, so the set available to her team may be narrower than the full list. An active Biopharma OS account is required.